Structured output from a tool, such as a weather reading with a temperature and a condition, must be encoded as a string before the Claude API's tool runner (beta) passes it to Claude. Numbers follow the same rule. A PHP tool casts a number with `(string)`, a Ruby tool calls `.to_s`, and a Java tool writes `BetaToolResultBlockParam.Content.ofString(String.valueOf(input.a + input.b))`. For an object with several fields, the PHP and Ruby encoders are `json_encode` and `JSON.generate`:

```php
run: fn (array $input): string => json_encode([
    'temperature' => '20°C',
    'condition' => 'Sunny',
]),
```

```ruby
JSON.generate({temperature: "20°C", condition: "Sunny"})
```